**A teammate flagged my tool's `description` in code review as "too thin." What should a Claude API tool description actually cover?**

Four things: what the tool does, when to use it, what data it returns, and what each parameter means. This definition is the thin version:

```json
{
  "name": "get_stock_price",
  "description": "Gets the stock price for a ticker.",
  "input_schema": {
    "type": "object",
    "properties": {
      "ticker": {
        "type": "string"
      }
    },
    "required": ["ticker"]
  }
}
```

It is too brief, `ticker` is never described, and Claude is left with many open questions about behavior and usage. A stronger version says that the tool returns the latest trade price in USD, applies when the user asks for a specific stock's current price, and provides nothing else about the company. It also describes `ticker` as "The stock ticker symbol, e.g. AAPL for Apple Inc."